# Boundary cases in Claude Managed Agents: URL matching and output size

Two automatic rules shape how an agent's tool traffic is handled. Each has an edge that is easy to misjudge.

## When two URLs count as the same

A vault stores credentials that Anthropic manages for you, and an MCP (Model Context Protocol) credential is paired with a server through its `mcp_server_url`. The comparison is normalized rather than byte-exact: scheme and host are lowercased, and default ports and trailing slashes are dropped. For a credential keyed to `https://crm.example.org/mcp`:

| Server URL | Result |
|---|---|
| `HTTPS://CRM.example.org/mcp` | Match |
| `https://crm.example.org:443/mcp/` | Match |
| `https://crm.example.org:9443/mcp` | No match: non-default port |
| `https://eu.crm.example.org/mcp` | No match: subdomain |
| `https://crm.example.org/tools` | No match: path |

If no other credential fits a server in the last three rows, the connection is not cancelled. It is attempted with no authentication.

## When a tool result is too large to hand over whole

The threshold is more than 100,000 characters, or roughly 25,000 tokens. Only the character figure is measured; the token figure is an approximation.

| Result | Handling |
|---|---|
| 96,000 characters from an MCP tool | Under the threshold |
| 100,001 characters from an MCP tool | Offloaded |
| 250,000 characters from `bash` | Offloaded |

An offloaded result is saved to a file in the sandbox. The agent sees a truncated preview together with the file path and can use `read` to get the full text. Built-in agent tools and MCP tools are treated alike, and the behavior requires no configuration.